Marta runs IT for a logistics firm and wonders how Claude Desktop can tell where each of her models runs, since she never filled in a region field for the entries. Her firm uses Claude Desktop on third-party (3P), the deployment in which an administrator's configuration builds the model picker, and the app sometimes moves work to another model on its own.

The answer is in the model IDs. In Claude Desktop 20.10192.0 or later, the app can continue work on another listed model when one is overloaded, fails, or has left the `inferenceModels` list. For those switches, it reads the region or gateway route from the parts of the ID that surround the model's name. In `eu.anthropic.claude-opus-5`, that part is `eu.anthropic.`. To predict which replacements are possible, Marta should compare those surrounding parts across the IDs in her `inferenceModels` list.